**`data_refreshed_at` and the other items unchanged from the Claude Enterprise reports**

`data_refreshed_at` is the timestamp in every Usage and Cost Analytics API (beta) response after which usage is missing or partial; earlier usage might be incomplete too. It carries over from the legacy Claude Enterprise usage and cost reports. Several other things match as well: the metric fields, the amount fields and the fields of a user `actor`. The date rules that bound a request are also shared, namely the earliest date, the 456-day lookback and the maximum span of 31 days.